Kenji builds data tools at a company that uses Claude on Google Cloud in the Anthropic managed offering. He has the `gcloud` command line installed and needs to drop one obsolete revision of a skill. He is unsure where his project and workspace belong in the request.

For Delete Skill Version (beta API reference) on Google Cloud, Anthropic managed, both go into the URL, ahead of the usual `/v1/skills/...` path. Authentication is a bearer token produced by `gcloud`:

```bash
curl https://claude.googleapis.com/v1/projects/$ANTHROPIC_GOOGLE_CLOUD_PROJECT/locations/global/workspaces/$ANTHROPIC_GOOGLE_CLOUD_WORKSPACE_ID/invoke/v1/skills/$SKILL_ID/versions/$VERSION \
    -X DELETE \
    -H 'anthropic-version: 2026-10-21' \
    -H "Authorization: Bearer $(gcloud auth application-default print-access-token)"
```

The host is `claude.googleapis.com`, the location segment is `global`, and `invoke` sits between the workspace ID and the skill path. Kenji fills in the project, workspace, skill and version variables, and the shell inserts the access token when the command runs.